Subagents launched by other subagents, at depth 2 and beyond, became visible in Claude Code's stream-json output on July 24, 2026, with version 2.1.219. A consumer of the stream could match each one to its origin, because the key was the spawning Agent `tool_use` id. These nested subagents appeared on the condition that the run set the `--forward-subagent-text` flag.